**I've got an old iPhone sitting in a drawer, and I'd like a phone with less on it for myself. Is Tinyphone only for kids and parents, or could it do that?**

It can be used that way. The Tinyphone plugin for Claude includes a skill named `tinyphone-focus-phone`, which covers using your own iPhone, or an old one from a drawer, as a phone with fewer apps through Tinyphone. The options it names are Essentials, Dumbphone and iPod. It also covers switching to another mode for a while when you need it. According to the listing, one phone is free, and you need Tinyphone for Mac on macOS 27.